To confirm what Anthropic stored after a PDF upload, check the filename, MIME type, byte size and creation timestamp that come back in the reply. All four sit in the file object returned by the Claude Files API, next to the identifier, the object type, a download flag and an expiration field:

```json
{"id": "file_011CNha8iCJcU1wXNR6q4V8w", "type": "file", "filename": "document.pdf", "mime_type": "application/pdf", "size_bytes": 1024000, "created_at": "2025-01-01T00:00:00Z", "downloadable": false, "expires_at": null}
```

Here `type` is `"file"` and the creation time is `2025-01-01T00:00:00Z`. A description of each field is available in the API reference.